**Success criteria in a Claude Code plan**

Success criteria state what "correct" looks like for a task in Claude Code. Claude needs to be clear on this in order to be confident in its results. The criteria should be made explicit while the plan is being written, during the Plan step of the Explore, Plan, Code, and Commit workflow. Defining them is one way to make the coding phase that follows go more smoothly.